To confirm once a day that the `gh` command, GitHub's command-line interface, is in working order, the Claude marketplace offers a plugin that runs the check along two separate paths instead of one. One path runs in the cloud through Claude Code, and the other runs through Cowork. That plugin is named GitHub CLI Health Check, and its page is claude.com/marketplace/plugins/github-cli-health-check.